**Citing whole numbered rules instead of single sentences**

Consider a board game assistant built on the Claude API that must point players to complete numbered rules, some of which run several sentences. Sent as plain text, the rulebook would be chunked into sentences. The developer can instead place each rule in its own text block, which makes that rule one chunk, the smallest piece Claude can cite, and the API leaves it undivided. The citations feature offers this control through the document type called a custom content document.